Dev spends his day on a travel-itinerary product but occasionally needs one quick look at a second workspace. He switches his whole terminal setup over, runs the command, and sometimes forgets to switch back.

The `ant` CLI can borrow a profile, meaning a stored sign-in, for a single command. Assuming he has already signed in under `other-ws` and made `default` active again, either line works:

```bash
ant --profile other-ws models list
ANTHROPIC_PROFILE=other-ws ant models list
```

Commands that follow keep using the active profile, so nothing needs undoing.

The two forms differ when `ANTHROPIC_API_KEY` or `ANTHROPIC_AUTH_TOKEN` is set. Those variables outrank a profile named by `ANTHROPIC_PROFILE`. In the latest version of `ant`, a request made with `--profile` ignores them unless a key or token is piped to the command.